**Reaching MCP stewardship without writing code**

A contributor whose work on the Model Context Protocol (MCP) is mostly documentation, specification work or community building has a route to area stewardship just as a code contributor does, with a scope matched to that kind of work. Whatever the pathway, the candidate needs a sponsor who is already a Maintainer or Core Maintainer, and the decision to approve rests with the Core Maintainers. This is how a Member becomes a Maintainer in the MCP Contributor Ladder, SEP-2148, a Final process proposal dated 2026-01-15.